In addition to prices and charts, the CoinGecko connector for Claude retrieves two other kinds of information. It can pull project fundamentals, and it can fetch crypto news. The news comes at either of two scopes, global or limited to a single coin. These capabilities appear in the connector's listing in the Claude marketplace on claude.com.